# Literal instruction following in Claude Sonnet 5

Literal instruction following means that a model does what a prompt says and does not add what the author may have meant. Claude Sonnet 5 interprets prompts in this way, and the tendency is strongest at lower levels of the effort parameter, the Claude API setting that trades capability for speed and cost.

Two behaviors follow. First, Claude Sonnet 5 does not silently generalize: an instruction shown for one item is not carried over to the next. Second, it does not infer requests that were never made. A prompt author who wants broad coverage must say so, as in "Apply this formatting to every section, not just the first one."

Precision is the gain. Claude Sonnet 5 generally performs better in API use cases where prompts have been carefully tuned, in structured extraction, and in pipelines where predictable behavior is wanted.

Frontend design shows similar precision in another setting. Claude Sonnet 5 follows explicit design specs exactly, which makes a concrete alternative a reliable way to move it off its default visual style. Such a spec can set the visual direction, layout, corner radius, typography, section structure, button hover behavior, and hex palette. These lines come from a spec for a landing page:

```text
Use 4px corner radius consistently across cards, buttons, inputs, and media frames.

Color palette should stay within this range:
#E9ECEC, #C9D2D4, #8C9A9E, #44545B, #11171B.
```

The radius line lists every element type that it governs, so its scope is stated and nothing is left for Claude Sonnet 5 to infer.